`pool_mode` is the PgBouncer setting to change to `session` when moving self-hosted Claude Managed Agents off transaction mode before the 0.20.0 upgrade. Set it in `pgbouncer.ini` or in your provider's settings, and update any override for your database or user. If you run PgBouncer yourself, stop it with its `SHUTDOWN` command and start it again. A mode change with no PgBouncer restart makes some API requests fail, and sessions can stop answering for several minutes unless you restart your servers.